**Q: Can I put the `pattern` from prefix_diff.py in my bug report as the confirmed cause?**

Report it as a guess. The script diffs consecutive request bodies to find edits that break preserved thinking, the Claude API check tying thinking blocks to their conversation on Claude Fable 5.1/5.2, Mythos 5.1/5.2, Opus 5.5+, Sonnet 5.5+ and Haiku 5.5. A value such as `pattern=system_rerendered` is phrased in the API's words, which makes it look official, but the script inferred it from your captures. The API's own response header is the authority. If the header and the script name different patterns, go with the header.